Yusuke Kaji, General Manager of AI for Business at Rakuten, named one lesson as the biggest from the company's work with AI agents when Anthropic interviewed him about Claude Managed Agents, Anthropic's suite of composable APIs for building and deploying cloud-hosted agents. He called it a hypothesis that Rakuten had validated through its journey: a company needs to "completely transform the way you work" in order to maximize the "marginal returns to intelligence."